Kwame handles software requests for a regional nonprofit. A program director wants her meeting history available in Claude, and Kwame keeps a simple inventory of what each add-on brings with it. Before he fills in the row, he needs the exact names of the functions involved.

The add-on she asked for is the Spinach AI plugin, which connects Claude to a user's Spinach AI meeting history. Its listing in the Claude marketplace has a "Tools" heading with three entries:

- TestConnection
- Search
- Fetch

Kwame can record the count as three and copy the names as written, with TestConnection spelled as one word with a capital T and a capital C. For the purpose column, he can use what the listing says about the plugin overall: it gives access to summaries, key decisions and action items from team syncs.